A museum coordinator is planning an exhibition with Claude. He has background documents that matter in every discussion of the show, plus a budget spreadsheet procedure that he needs only now and then. He is unsure where each belongs.

Anthropic's "Skills explained" guide separates the two by how they load. Claude Projects provide static reference material that is always loaded, and the guide recommends them for background knowledge and context that should inform all conversations about a specific initiative. The exhibition documents fit there.

Skills are folders of instructions, scripts and resources. The guide recommends them for procedural knowledge and executable code that activates only when relevant. Because a Skill loads on demand, it saves the context window. The spreadsheet procedure fits a Skill, since its full instructions load only when a task matches it.